An engineer at a freight logistics company has inherited three services built on earlier Claude versions: a shipment email sorter, a route-notes summarizer and a dispatcher chat assistant. Her manager asks for an upgrade plan, and she needs to know how many documents to read and which ones.

The Claude Platform documentation has four model migration guides, each about moving from previous Claude versions to the latest models:

- Claude Fable 5.2 and Claude Mythos 5.2 migration guide
- Claude Opus 5.6 migration guide
- Claude Sonnet 5.6 migration guide
- Claude Haiku 5.5 migration guide

Her reading list follows from the target she chooses for each service. If the sorter moves to Claude Haiku 5.5 and the other two move to Claude Sonnet 5.6, she needs two of the four guides. To choose those targets, she can review Anthropic's Models overview for performance comparisons.